Two different causes produce a 429 with type `rate_limit_error` on the Claude API: exceeding a rate limit, and growing token usage on a model faster than the ramp limit allows. Logging only the status and type hides which one occurred. On the Messages API, a nested field marks the second case:

```text
error.details.error_code
```

When the cause is a ramp limit, that field holds `ramp_limit_exceeded`.